The `rename` command gives a file or directory a new name or location in the Claude API memory tool, where Claude requests operations and your handler (the application code that runs them) carries them out. It takes `old_path` and `new_path`. The recommended success reply is `"Successfully renamed {old_path} to {new_path}"`. Two limits apply: the handler should not overwrite a destination that already exists, and it should reject the call when `old_path` is the `/memories` root.

```json
{
  "command": "rename",
  "old_path": "/memories/draft.txt",
  "new_path": "/memories/final.txt"
}
```